Priya and her partner are thinking about adding a room at the back of their house. Neither of them has ever used 3D software, and Priya wonders whether they would need to take a course before they could see their idea as a model.

According to the Trimble SketchUp listing in the Claude marketplace, they would not need one to begin. The listing says: "No modeling experience required to get started." The SketchUp connector for Claude works from a description given in conversation, and Claude generates the model, so the first step is explaining what they want built. A room addition is one of the examples the listing names. The claim is about getting started, and the models Claude produces are then theirs to open, refine and share.